Renaming a chat might not show up as a newer timestamp in the Claude Compliance API, while a new message, a move into or out of a project, or a deletion in claude.ai will. The field that follows these rules is `updated_at`, found on each chat that `GET /v1/compliance/apps/chats` lists. Code that watches this value should not count on it to reveal renames or similar edits.